# Keys at the permission prompt in Claude Code

A permission prompt is where Claude Code asks whether an action may go ahead. Several keys take on a special meaning there, and comparing each with its everyday role makes them easier to remember.

In the prompt input, `Tab` accepts the selected autocomplete suggestion while suggestions are showing. On most permission prompts, with **Yes** or **No** focused, it opens a comment field on that option so that the answer can carry a note. A second `Tab` closes the field.

During a turn, `Esc` stops the response or tool call, Claude keeps the work done so far, and queued messages go out next. At a permission prompt, `Esc` is a refusal equivalent to **No** without a comment. It also closes open dialogs, and when a footer item such as a subagent panel row is selected, it deselects the item and does not interrupt.

`Shift+Tab` normally cycles the permission modes: `default`, which the mode indicator labels Manual, and `acceptEdits`, followed by `plan`, `bypassPermissions`, and `auto` where those are available. On a file permission prompt it closes a comment field if one is open. With no field open, it selects the option that allows the action for the rest of the session, provided the prompt offers that option. At the plan approval prompt, the key approves the plan.

An open permission prompt from a background subagent does not block `Ctrl+X Ctrl+K`. Pressed twice within 3 seconds, that shortcut stops all running background subagents in the session. It has a second effect, which is that artifact auto-replies stay off for the rest of the session.